Ines has set `cache_control` on ordinary tool definitions before. Now she passes a browser object in `tools`, and she sees no JSON definition to edit. She considered patching the serialized entry by hand.

The browser toolset (`browser_toolset_20260801`), a beta helper in the Anthropic TypeScript SDK, is sent as a single `tools[]` entry that declares a family of member tools such as `navigate` and `screenshot`. To set other fields on that entry, she uses the `toolConfigs` option when constructing her driver:

```ts
const browser = new MyBrowser(backend, {
  toolConfigs: { cache_control: { type: 'ephemeral' } },
});
```

`MyBrowser` is her subclass of `BetaAbstractBrowserToolset20260801`. With `toolConfigs` left unset, no such fields are sent. It is separate from `configs`, the option that turns individual members on or off.